Claude Code gets used in a wide variety of ways by engineers at MagicSchool, a K-12 AI platform, according to Staff Data Scientist Chris Rohlfs. Some connect it to Notion and Linear for project management. Rohlfs himself uses it to create and simplify documentation or to check that content follows the company's style guides. He also reported that some team members have assigned Claude Code simpler, low-stakes tickets, and that it handled them without incident.